**Canva Enterprise compared with Canva Pro/Teams in the canva-creator skill**

Anthropic's small-business plugin includes canva-creator, a skill that produces Canva designs for social posts from an approved brief. Several of its steps change with the owner's Canva tier.

| Step | Enterprise | Pro/Teams |
|---|---|---|
| Finding image slots | Read field names from `dataset[].label` on the brand template via `GET /v1/brand-templates/{id}` | Count every distinct image rectangle in the template |
| Brand kit colors and fonts | Included in the asset inventory | Not listed as an available asset |
| Resolving the template | `GET /v1/brand-templates`, filtered by asset type | `GET /v1/designs?ownership=any&query={template name}`, then show the top 3 and have the owner confirm one |
| Generating candidates | `POST /v1/autofills` for each candidate, with the template ID and field values | `POST /v1/designs` to create copies |

The largest gap is in generation. On Enterprise, autofill places the field values into the template. On Pro/Teams, Claude describes the text and image edits, the owner applies them in Canva, and the design IDs are collected back.

Other instructions hold on every tier. Each image slot is listed individually under a name like `Header_Image` or `Product1_Image`, which matters for carousels and product grids that can have 5+ slots, compared with the usual 1-2 on a square Instagram post. The template is resolved once per session and reused across calendar rows unless the calendar mixes asset types. The asset inventory draws on the brief's text, product image URLs read at pre-flight from a connected storefront, and photos either on the owner's disk or already in Canva, which `GET /v1/assets` returns. A caption's price must be taken from the storefront's returned value or the brief and never recalled from memory.